While tidying the configuration of a meeting-summary service, a developer wants every setting spelled out, including how much effort Claude spends. Existing requests leave that field out, and the developer hesitates: conversations already in progress have cached history, and changing effort is known to invalidate the messages cache.

Writing the default down is safe. On the Claude API, setting `output_config.effort` explicitly to the model's default effort is equivalent to omitting it, so pinning the default costs nothing in prompt-cache invalidation. A request that names the default and one that says nothing are treated alike.

The equivalence covers only the default for the model in use. Moving the top-level `output_config.effort` to a different level between requests behaves like changing thinking parameters: it invalidates the messages cache, and on some models the tools and system caches too.